Anthropic's async tool loop tutorial, which builds a Messages API loop that runs a slow tool in the background, has two prerequisites for every language: the latest version of the SDK and a credential that the SDK can find. On your own computer, signing in with the CLI provides that credential. One further requirement applies to the C# version of the program, which needs .NET 9 or later.